A reader who wants to know how Anthropic's privacy-preserving usage analysis system is built, or how its privacy was evaluated, can find both covered in detail in one publication. The same publication describes the separate version of the system that serves to improve Anthropic's safety systems. That publication is Anthropic's research paper on Clio, the system Anthropic uses to understand trends and behaviors without compromising individual privacy or customer confidentiality.